**Temporary reminders in user turns count as history edits**

A common harness trick adds a reminder text block to the current user turn and deletes it before the following request. Once sent, that block is part of the conversation that later `thinking` blocks were signed against, so removing it breaks preserved thinking on the Claude API. Adding a text block to an already sent turn breaks it in the same way. The prefix check reports these edits under kind `blocks_removed` or `blocks_inserted`, with the pattern `reminder_stripped`, `history_block_stripped` or `block_inserted`.